**Which optional headers can go on a request that archives a vault?**

A request that archives a vault (a credential store for agents in sessions) through the Claude API can carry a version string, a list of beta values and a workspace ID string. None of the three is marked as required. The version string goes in `anthropic-version`, the array of `AnthropicBeta` values goes in `anthropic-beta`, and the workspace string goes in `anthropic-workspace-id`. These are the header parameters of the beta Archive a Vault endpoint, `POST /v1/vaults/{vault_id}/archive`.